A state machine inside a funeral flower ordering assistant tracks each time the agent consults a stronger model. It discards its record once the consulting thread ends, and occasionally a guidance message then arrives with no record to attach to.

The stronger model is a Claude Managed Agents (beta) advisor, consulted on a platform-spawned thread named `anthropic.advisor`. The typical event order is:

1. `session.thread_created`
2. `session.thread_status_running`
3. `agent.thread_message_received`, carrying the advice
4. `session.thread_status_idle` with `stop_reason: end_turn`
5. `session.thread_status_terminated`

That order is typical, not guaranteed. The advice can arrive after the advisor thread's idle or terminated event, so neither one means "advice already delivered." Only `agent.thread_message_received` with `from_agent_name` set to `anthropic.advisor` signals delivery. The state machine should keep its record past termination and accept a late message. It should not wait indefinitely, because a session-level `user.interrupt` terminates the advisor thread with no advice delivered.